Before a session in Claude Managed Agents (beta) can mount a local file, that file needs an ID from the Files API. Uploading it returns an object whose `id` supplies the value. Session creation then refers to the file by that ID, optionally with a path, in an entry of the `resources` array called a file resource (`type: "file"`). Because resources are resolved while the session is created, a bad `file_id` shows up on the create call. In TypeScript:

```ts
const uploaded = await client.beta.files.upload({
  file: fs.createReadStream("orders.csv"),
});

const session = await client.beta.sessions.create({
  agent: agent.id,
  environment_id: envId,
  resources: [
    { type: "file", file_id: uploaded.id, mount_path: "/orders.csv" }
  ],
});
```